**`zoom` keeps the coordinate frame**

`zoom`, a member of the Claude API's browser use tool (`browser_toolset_20260801`), returns a zoomed image of a `region` without altering the coordinate frame. The `region` is expressed in full-viewport pixels, the same space as a full-viewport `screenshot` with its origin at the page's top left. Coordinates that a supported model such as `claude-sonnet-5-5` emits after receiving the zoomed image are also full-viewport pixels, so they are not positions inside the zoomed picture.